A developer of a real-estate listing assistant has a helper that stamps `strict` onto every tool definition. After she adds the entry that lets the model pause for a slow floor-plan render, each request fails with a 400 error.

That entry is the wait tool of async tools on the Messages API (Claude Opus 4.8 and newer), the feature that lets a slow call be answered as running and finished later. Among the optional tool properties, the wait tool accepts `cache_control`, as any tool does. It takes none of the others, such as `strict`, `defer_loading`, `allowed_callers` and `eager_input_streaming`, and any one of them makes the API return a 400.

Her helper should skip this entry and leave it in its plain form, where `max_wait_seconds` is the tool's own optional setting:

```json
{ "type": "wait_20261101", "name": "wait", "max_wait_seconds": 600 }
```